A Java application calling Claude in Amazon Bedrock (`bedrock-mantle`) can pick up its region from the environment, from the AWS config file, or from EC2 instance metadata. The default AWS Region provider chain does this lookup. The Java SDK doesn't consult the environment unless asked, and the way to ask is to build the client with `AnthropicOkHttpClient.builder().backend(BedrockMantleBackend.fromEnv()).build()`. The piece that triggers the read is `BedrockMantleBackend.fromEnv()`.